**We keep our service's code on GitHub and want a Claude Managed Agent to refactor it. Should I upload every source file through the Files API?**

Mount the repository instead. Claude Managed Agents has a session resource for this, `type: "github_repository"`, which goes in the `resources` array when you create the session. The platform clones the repository into the session container during initialization, so the code is already on disk when the agent begins executing. Files attached from the Files API are mounted read-only, whereas the agent can edit a cloned repository.

```ts
const session = await client.beta.sessions.create({
  agent: agent.id,
  environment_id: envId,
  resources: [
    {
      type: 'github_repository',
      url: 'https://github.com/owner/repo',
      authorization_token: process.env.GITHUB_TOKEN,
    },
  ],
});
```

In this TypeScript call, `authorization_token` is a GitHub Personal Access Token with access to the repository.